**Using console sign-in credentials with Claude Code and Amazon Bedrock**

If you access AWS as the root user, as an IAM user, or through federation with IAM, AWS recommends signing in through the browser with your AWS Management Console credentials. Claude Code on Amazon Bedrock works with the temporary credentials this produces. They expire within 12 hours at most, at which point a fresh sign-in is needed. Check first that your AWS CLI is at version 2.32.0 or newer, because the command depends on it:

```bash
aws login
```